In a Windows app for virtual cooking classes, one attendee leaves, and the developer's code has to find which window on screen belonged to that person. He is deciding what to store so that the lookup is possible.

The `VideoCanvasManager` class in the Zoom plugin's Windows example, part of Anthropic's knowledge-work-plugins repository, keeps two things per participant: a window handle (`HWND`) and an `IZoomVideoSDKCanvas*`, the Zoom Video SDK canvas that subscribes video to a window. Self video is stored separately in a pair of plain members. Remote users are tracked with two `std::map` members, both keyed by `IZoomVideoSDKUser*`, one mapping to the window and the other to the canvas.

```cpp
// Self video
HWND m_selfVideoWindow;
IZoomVideoSDKCanvas* m_selfCanvas;

// Remote users: user -> window mapping
std::map<IZoomVideoSDKUser*, HWND> m_userWindows;
std::map<IZoomVideoSDKUser*, IZoomVideoSDKCanvas*> m_userCanvases;
```

`SubscribeToUser` also checks `m_userWindows` and returns early if the user is already subscribed.